**Prepping values before I bother our Owner**

*Our identity provider is private, and we picked the Tunnel OAuth configuration method for an MCP tunnel connector in Claude Enterprise. What should I gather, and does anything have to be in place first?*

The authorization server needs its own tunnel route before you start. Once that route exists, gather five values for the Owner who adds the connector: **Issuer**, **Authorization endpoint**, **Token endpoint**, **Registration endpoint (optional)** and **Requested scopes**. Tunnel OAuth configuration is the connector setting that stores these values, so your metadata documents stay as they are.

Take each endpoint's path from the authorization server's metadata, usually at `/.well-known/oauth-authorization-server` or `/.well-known/openid-configuration`, and copy it without edits. A metadata path of `/oauth/token` goes into your value as `/oauth/token`.